A todo log built only from assistant messages in the Claude Agent SDK cannot match a status change back to the task it belongs to, because the input that creates a task has a `subject` but no assigned ID. To find the ID, look at the user message whose `tool_result` block matches the `TaskCreate` call. Its `tool_use_result` field contains the ID at `task.id`, in both TypeScript and Python.

```typescript
function createdTaskId(result: unknown) {
  // result is message.tool_use_result from the matching user message
  const out = result as { task?: { id: string } };
  return out?.task?.id;
}
```